**Q: So I allowed all of Anthropic's published IPs for reaching Claude, and now people on our locked-down network can't sign in to Claude Console. What else could be blocked?**

Check hCaptcha first. Sign-in loads a browser check from hCaptcha, and it can fail when your network blocks that check. Add these hosts to your outgoing allowlist:

```text
hcaptcha.com
*.hcaptcha.com
```

The underlying cause is that Anthropic's inbound IP addresses, the ones your network connects to for its services, don't cover everything that Claude Console and claude.ai load. Both pull resources from other hosts. The hCaptcha check is one example of such a resource, so it may not be the only outside host involved.